**Q: My coding agent on the Claude API reads files and runs tests for ages. Most of that earlier output is dead weight by now. Can I clear it mid-run and keep going?**

Context editing does this. It removes old `tool_result` blocks, the blocks that return tool output to Claude, from the conversation history once they have served their purpose. You don't have to restart the conversation.

A long agent loop can produce hundreds of intermediate results that were useful at the time and aren't needed anymore. In your case, that might be a test run from before a fix you have since made. Those blocks consume the context window as they accumulate, and trimming them frees space for the remaining work.